Back home after a makers' gathering, a bicycle mechanic notices that his little keyboard computer tries to join a wireless network every time it starts, shows the outcome on screen, and only then offers its menu.

This behavior comes from the Claude Buddy bundle installed by the m5-onboard skill, part of the cwc-makers plugin in Anthropic's claude-plugins-official repository. On every boot, the bundle's `main.py` connects to a hard-coded event WiFi with SSID `cardputer` and shows the result on the LCD before the launcher menu appears. The credentials live in `buddy/device/wifi_event.py`. The connect is best-effort, so the launcher always continues even when it fails, and the device remains usable in his workshop. For use outside the event, the skill gives two options: edit `wifi_event.py`, or remove the `_connect_wifi_with_splash()` call from `main.py`.